**Batch and synchronous calls in Zoom Scribe**

Five of the six Scribe operations in the Zoom AI Services API deal with batch jobs, and all five have paths under `/aiservices/scribe/jobs`. A synchronous Scribe call goes to the remaining endpoint, which has a path of its own and uses POST:

```
POST /aiservices/scribe/transcribe
```

According to the endpoint inventory in the partner-built Zoom plugin for Claude, hosted in Anthropic's knowledge-work-plugins repository, the operation ID for that synchronous endpoint is `createFastAsr`.